**Choosing content for a trial run**

A QA engineer at a community-moderation tool has a folder of deliberately nasty sample posts and plans to reuse it to prove that a new forum operator's connection works. The tool's company holds the storage bucket for this operator.

That folder is the wrong input. To verify an Enterprise Frontier Safeguards (EFS) setup on Claude Platform when the platform holds the bucket, the engineer sends test requests through the workspace with EFS on, with the operator's user profile ID in the `anthropic-user-profile-id` header. Anthropic attributes these requests to the forum operator, so the test content should be harmless, such as a request to summarize a short gardening post.

The engineer then watches for new objects under `slab/` or `safeguards-data/slab/` in the bucket. A different check applies if another workspace already writes to that bucket or if the customer holds its own.